`incident-investigate`, from Anthropic's claude-tag-oncall plugin, holds back its full ranked report and tables until the final post, which is marked `🏁 [Investigation complete]`. By default that post includes a chart of the key signal and/or a mechanism diagram. Where it appears depends on the kind of channel. In a dedicated incident channel it is also sent to the channel's top level, and in a monitoring channel, a team's standing channel for alerts, it stays in the alert's thread.